"Why did it mention only one problem in a change this large?" asks an engineer on a smart-thermostat firmware team. The team's checking prompt contains the words "be conservative," added long ago to keep the comments manageable.

That phrase is a likely cause. When a code review prompt tells Claude Opus 5 to "be conservative" or to "only report high-severity issues," the model might follow the instruction literally and report less. Problems the team would have wanted to see may never reach the page.

The better pattern splits the job in two. The first prompt asks Claude Opus 5 to report everything it finds, with the restricting phrase removed. A separate pass then filters those findings down to the ones worth an engineer's attention. Claude Opus 5's additional findings are mostly real issues rather than false positives, so the fuller list is worth filtering.